**When claude.ai skills reach the terminal**

At the start of a terminal session, Claude Code fetches the skills enabled on the signed-in claude.ai account as a background download. A developer who expects those account skills in the terminal should check two things first: that the session is signed in with a claude.ai account, and that the installed Claude Code version is at least v2.1.273, the minimum for the terminal. This startup download is how Claude Code syncs skills from claude.ai.